Charges for inference calls that begin just after an administrator enables agent reviews on a self-hosted Claude Managed Agents server have a simple explanation. Completing the setup in the console kicks off a check with no delay. During it, content from recent sessions goes to the inference provider that the server uses, and you pay for the calls. The feature responsible is risk detection, and this is its first check.